Users who reach Anthropic directly or through a gateway got advance notice of a coming change in Claude Code 2.1.339. If their session doesn't receive the replacement server-side check, a warning tells them that the built-in one is ending. A separate warning for the same two connection types explains what will be different afterward for hooks that edit tool input. Both notices concern the built-in safety check of auto mode.